**Troubleshooting an embedded Zoom meeting on the web**

The `build-zoom-meeting-sdk-app` skill in the partner-built Zoom plugin lists several troubleshooting phrases among its triggers, including "join meeting failed", "joining meeting timeout", "waiting room" and "hide meeting password", alongside build requests such as "embed zoom meeting", "add zoom to website", "meeting sdk", "join meeting programmatically" and "meeting bot". Its advice for the Zoom Meeting SDK, arranged by symptom, runs as follows.

**Something is failing and the cause is unclear.** Use the 5-Minute Runbook (`RUNBOOK.md`) before deep debugging.

**The trouble concerns OAuth or signatures.** The `zoom-oauth` skill covers authentication flows.

**Devices or networks may not be ready.** On the web, the `probe-sdk` skill gives pre-join diagnostics, run before Meeting SDK init and join to gate low-readiness devices and networks.

**Zoom's interface looks broken.** Check for a global reset, since a rule such as `* { margin: 0; }` breaks Zoom's UI. Scope styles to the app's own container:

```css
/* BAD */
* { margin: 0; padding: 0; }

/* GOOD */
.your-app, .your-app * { box-sizing: border-box; }
```

**The toolbar falls off screen in Client View**, the full-page view. Scale the Zoom UI down:

```css
#zmmtg-root {
  position: fixed !important;
  top: 0 !important;
  left: 0 !important;
  right: 0 !important;
  bottom: 0 !important;
  width: 100vw !important;
  height: 100vh !important;
  z-index: 9999 !important;
  transform: scale(0.95) !important;
  transform-origin: top center !important;
}
```

The `z-index: 9999` line addresses a separate fault. The skill calls it critical for single-page apps such as those built with React or Next, where it keeps Zoom's UI from sitting behind the app shell or overlays.